The computer toolset (`computer_toolset_20260801`) in the Anthropic TypeScript SDK's beta helpers lets a model such as `claude-sonnet-5-6` operate a desktop, and the screen's contents steer that model. A page, a document or a message may try to get it to type into the wrong window or set off consequential actions. Unless your driver targets a throwaway machine, put three safeguards in place first: isolate the desktop, gate consequential actions with the `confirm` approval callback, and handle the screen as untrusted.